A chat-ops bot edits a single message in a team channel while Claude plans a database move. Its developer reads the raw event stream and needs to know where one status line ends and the next begins.

With thinking titles, the beta Messages API feature enabled by streaming, `thinking.display` set to `"titles"`, and the `thinking-display-titles-2026-12-01` header, each title is its own server-sent event:

```sse
event: content_block_delta
data: {"type":"content_block_delta","index":0,"delta":{"type":"thinking_delta","thinking":"Outlining the provisioning and replication setup step.\n"}}

event: content_block_delta
data: {"type":"content_block_delta","index":0,"delta":{"type":"thinking_delta","thinking":""}}
```

The event is a `content_block_delta`, its `delta` has the type `thinking_delta`, and the title is the `thinking` string, ending in a newline. One event holds one title, so the bot doesn't need to stitch fragments together. The second event above has an empty `thinking` string and should be skipped. Whenever a non-empty string arrives, the bot overwrites the channel message so that it shows the latest title.